A developer looking for token refresh locks, retries, queue-based handling of webhooks, or circuit-breaker and reconciliation fallbacks for a Zoom integration is sent to dedicated reference files in the partner-built Zoom plugin in anthropics/knowledge-work-plugins. Those files are `automatic-skill-chaining-rest-webhooks.md`, `meeting-webhooks-oauth-refresh-orchestration.md` and `distributed-meeting-fallback-architecture.md`, linked under `../references/`. The pointer to them appears in the overview of the plugin's meeting-details-with-events guide, which groups these topics as "implementation-heavy orchestration patterns".